Suppose a streamed answer from `claude-sonnet-5-5` reaches its output limit halfway through a word, and the closing `message_delta` event carries a token:

```sse
event: message_delta
data: {"type": "message_delta", "delta": {"stop_reason": "max_tokens", "stop_sequence": null, "stop_details": {"type": "max_tokens", "resumption": {"type": "available", "token": "Er0BCkYIBxgC..."}}}, "usage": {"output_tokens": 32768}}
```

The turn is paused, and a follow-up request can resume it. The resuming stream sends the unfinished block again from its start and flags output that was already returned with `"replayed": true`. This ability to finish one turn across multiple requests is called Resumable Messages. It is a beta feature of the Claude API, with the beta header `resumption-2026-10-08`.